Picture a customer clicking a button in your product that starts work billed to them. Verifying their link at that moment is one of three timings open to you. Another is to wait for a refused request, then look up its cause and confirm the link. The third is a recurring pass over all customers. The trade-off is request volume against how early you notice an unlink. This timing decision falls to every product that uses Linked billing in the Claude Platform OAuth beta.